`BASH_DEFAULT_TIMEOUT_MS` sets the default timeout, in milliseconds, for a foreground command run through Claude Code's Bash or PowerShell tool. Its default is 120000, which is 2 minutes. The variable can also reach background commands: in unattended sessions, a value higher than the default time limit for background commands replaces that default. That background time limit requires Claude Code v2.1.285 or later.